**A guessed value for expiring a system note**

Someone wanting a note to lapse after one exchange might write this in a Claude Messages API request:

```json
{ "role": "system", "clear_at": "next_turn", "content": "Skip the greeting." }
```

Validation answers `Input should be 'next_user_message' or 'never'`, since those are the only accepted values. Changing it to `"next_user_message"` fixes the entry. Attaching the same field to a `user` or `assistant` message fails differently, with `clear_at is only permitted on role 'system' messages`. Both checks belong to turn-scoped system messages, a beta that also requires the `mid-conversation-system-clear-at-2026-08-21` header; leaving the header out causes a third, separate error.